**Reading backward from `claude-haiku-4-5-20251001` to Claude 1**

Among the retired models for which Anthropic lists `claude-haiku-4-5-20251001` as the recommended replacement are four whose IDs run from `claude-1.0` through `claude-1.1` and `claude-1.2` to `claude-1.3`. Together they make up Claude 1. Developers using them were told on September 4, 2024 that retirement was coming, and it took effect on November 6, 2024 on Anthropic-operated platforms. On the Claude API, the Messages API answers a request to a retired model with a 404 `not_found_error`.